**Reusing the same report instructions on every task**

A consulting firm's internal assistant produces slide decks, spreadsheets and client memos. The developer pastes a long block of house rules and helper scripts into prompts by hand, guessing each time which block applies.

Agent Skills on Claude Platform are built for this. A skill is a reusable package of instructions, metadata and optional scripts, and Claude uses it automatically when it is relevant to the task at hand. Skills come in two kinds. Anthropic's pre-built Agent Skills cover PowerPoint, Excel, Word and PDF files, which matches the firm's decks, spreadsheets and memos. Custom Skills are ones you write yourself and upload to your workspace, so the developer can package the house rules and helper scripts as a Custom Skill and stop pasting them.